**Old recovery code after switching on a new option**

A cookbook publisher's tool asks Claude for whole chapters, and its developer wrote recovery code for early stops by following the instructions for each feature the tool uses. Now she wants unfinished chapters to carry on from where they stopped.

Resumable Messages on the Claude API lets a turn pause and continue later with a token. It is in beta and needs the `resumption-2026-10-08` beta header. It is provided under the customer's agreement with Anthropic, such as the Commercial Terms of Service, and the Beta Services section of the Service Specific Terms.

Her existing recovery code needs a review. Once a request enables Resumable Messages, its rules for SDK helpers, tools, message threads and other features take the place of the steps that those features' own pages give for the same stop.